A new product manager has just added the Rippit plugin to Claude and stares at an empty chat, unsure what a good first request looks like for a tool that analyzes every row of a dataset.

Rippit's marketplace listing offers three example prompts:

- "Read every support ticket from last quarter and rank the product issues driving the most volume."
- "Upload this CSV of lost deals and tag each one by the reason the customer gave."
- "Compare competitor pricing pages with what customers say about price"

One ranks issues across a quarter of support tickets, one tags every lost deal in an uploaded file, and one sets competitor pricing pages against customer comments on price. With support data loaded into Rippit, the product manager could start with the first prompt as written.